An animal shelter's intake form turns volunteers' notes into JSON with a name, an age and a species that must be `dog`, `cat` or `other`. The old trick was ending each request with an `assistant` message containing `{`, known as a prefill. Claude Opus 5.6 (`claude-opus-5-6`) rejects a prefill with a 400 error.

Structured outputs, set through `output_config.format` in the Claude Messages API, are the replacement: they make the response follow a JSON schema. Remove the prefill, end `messages` with a `user` message holding the notes, and supply the schema. Give the species field an `enum` listing the three values, which limits it to those options.

One exception matters if the shelter picks an older model. On Claude 5.5 and earlier models, capitalization falls outside the `enum` limit, so code there should allow for differences in case.